**A letter to a colleague starting on Claude in Microsoft Foundry**

Dear Tomasz,

You asked what to know before pointing your Python prototype at Foundry. Four things will shape your first week.

First, `model` carries a deployment name. A deployment is named after its model ID by default, so a Claude Opus 5.6 deployment that nobody renamed is `claude-opus-5-6`. If someone chose a custom name in the Foundry portal, send that name instead. Our C# and Go teammates spell the field `Model`.

```python
from anthropic import AnthropicFoundry
from azure.identity import DefaultAzureCredential, get_bearer_token_provider

client = AnthropicFoundry(
    resource="example-resource",
    azure_ad_token_provider=get_bearer_token_provider(
        DefaultAzureCredential(), "https://ai.azure.com/.default"
    ),
)
message = client.messages.create(
    model="claude-opus-5-6",  # the deployment name
    max_tokens=1024,
    messages=[{"role": "user", "content": "Hello!"}],
)
```

Second, don't write code that reads your remaining token allowance from response headers. Foundry omits Anthropic's standard `anthropic-ratelimit-tokens-*`, `anthropic-ratelimit-input-tokens-*` and `anthropic-ratelimit-output-tokens-*` headers, in their `-limit`, `-remaining` and `-reset` forms. You manage rate limiting with Azure's monitoring tools.

Third, going over the rate limit produces `429 Too Many Requests`. Your application should retry with exponential backoff, lengthening the wait after each failed attempt. If the limit is too low for your workload, consider requesting an increase through the Azure portal or Azure support.

Fourth, there are no credits to buy before you begin. Usage is counted in Claude Consumption Units (CCUs) and invoiced monthly in arrears. CCUs are not prepaid, and there is no CCU balance or commitment. So read a 429 as a rate limit message, because no CCU balance exists that could have run dry.

Best,
Ingrid